A timestamp or request ID inserted into a system prompt or tool schema makes that text differ between Claude API requests. Finding such interpolated values, and measuring the size of the system prompt and tool schemas themselves, is the job of the prefix check. A reviewer performs it while estimating an application's cost from its code, by reading how each request is assembled.